`/model`, `/config`, `/login` and `/logout` are built-in Claude Code commands for the model, the settings and the account. `/model` views or switches the active model. `/config`, which has the alias `/settings`, opens configuration settings such as theme, defaults and editor mode. `/login` and `/logout` are used to authenticate, switch accounts or sign out.